**Q: Where do I see which model a thread's agent uses? Bedrock, Managed Agents. Is it just a string?**

It's an object, found at `agent.model` on each thread. The documented example response for List Session Threads in the beta Managed Agents API on Amazon Bedrock shows four fields in it: `id`, `effort`, `inference_geo` and `speed`.

```json
"model": {
  "id": "us.anthropic.claude-sonnet-5-5",
  "effort": {
    "type": "low"
  },
  "inference_geo": "inference_geo",
  "speed": "standard"
}
```

Read the model identifier from `agent.model.id`, which is `us.anthropic.claude-sonnet-5-5` in this sample. Note that `effort` is itself nested, so the value `low` sits at `agent.model.effort.type`, whereas `speed` is a plain string. These are example values, and the sample simply repeats the field name as the value of `inference_geo`.